Ten minutes is the time Claude asks for at the start of privacy-legal setup, so that it can learn what kind of privacy team it is serving before it takes on any work. The work it promises afterward covers data processing agreements (DPAs), data subject access requests (DSARs), privacy impact assessments (PIAs) and watching for changes in regulation. That opening script is written into `cold-start-interview`, a skill of the privacy-legal plugin in Anthropic's claude-for-legal repository on GitHub.